**Claude Fable 5.2: unchanged, cheaper, breaking**

Claude Fable 5.2 is a mostly drop-in successor to Claude Fable 5.1.

- **Unchanged:** the API surface, always-on adaptive thinking, the restriction on forced tool choice, and the data retention requirement.
- **Cheaper:** $8 USD per million input tokens and $40 USD per million output tokens, down from $10 USD and $50 USD.
- **Breaking:** failed prefix checks (edits to earlier turns) return a 400; Claude Fable 5.1 can't read its thinking blocks; `computer_20251124` returns a 400 except on Amazon Bedrock; and its advisor, with the beta advisor tool, must be Claude Fable 5.2 or Claude Mythos 5.2.